An MCP client could answer a sampling request with `claude-3-haiku-20240307` even though the server hinted at `gemini-1.5-flash`. Crossing to another provider or another model family is allowed at the MAY level, on one condition: the chosen model has to fill a similar niche. The Model Context Protocol grants this latitude for the `name` field of `ModelHint`, which version 2026-07-28 deprecates under SEP-2577.